**What is the DocuSeal plugin I see in the Claude marketplace?**

DocuSeal is a plugin listed in the Claude marketplace for signing, sending and managing documents. Its listing carries the tagline "Sign, send & manage documents with DocuSeal" and describes three jobs that a user can do through Claude. The first is creating document templates. The second is sending those templates out for signing. The third is tracking submission status, which means checking where a document sent for signature stands. All three steps happen through Claude, and the listing includes an "Add to Claude" link.